Cache lifetime in Claude API prompt caching, also called the TTL, is 5 minutes unless a longer option is chosen. Every use of the cached content refreshes the entry, and the refresh carries no additional cost. For workloads where 5 minutes is too short, a 1-hour cache duration is available. That longer duration costs more: 1-hour cache writes are priced at 2 times the base input price, compared with 1.25 times for 5-minute writes.